**We run a parent org with several linked orgs. Can one key list the connectors of each child?**

Yes, through the `organization_id` parameter on List Connectors (`GET /v1/organizations/connectors`, beta, Claude Enterprise only). The key must have the `read:compliance_org_data` or `read:org_audit` scope and have been created for all of the parent's linked organizations. Pass the child's UUID or its `org_`-prefixed ID.

A value in neither format gets a 400. You get a 404 if the organization is not a child of the key's parent, or if the Connectors API is unavailable there. Every other key may name only its own organization; naming another returns 404. A key that has no organization of its own has to send `organization_id` on every call.